Tide and wind readings from a marina's buoys pass through a Rust collector and then a Go API that serves boaters. The lone engineer wants each component to ask Claude, via Google Cloud, for a plain-language summary without hand-writing HTTP calls.

Both languages have Anthropic SDK support for Claude Models on Google Cloud (Google managed), the offering that Google operates in Agent Platform, and each takes two install commands.

Go connects through `vertex.WithGoogleAuth()` and needs the SDK plus its `vertex` package:

```bash
go get github.com/anthropics/anthropic-sdk-go/v2
go get github.com/anthropics/anthropic-sdk-go/v2/vertex
```

Rust uses `vertex::Client`, with the `vertex` feature enabled on the `anthropic` crate and `tokio` added beside it:

```bash
cargo add anthropic --features vertex
cargo add tokio --features macros,rt-multi-thread
```

The SDK client relies on Application Default Credentials, so the engineer might need to run `gcloud auth application-default login`.